An Excel workbook opened in Google Sheets shows no Claude entry under Extensions, and the same holds for a Word file in Docs or a PowerPoint deck in Slides. The file has to become a Google file before Claude can work on it. Choose File > Save as Google Sheets (or Save as Google Docs, or Save as Google Slides), and the converted copy is the one where Claude for Google Workspace, currently in beta, can be opened.